The permission prompt in Claude Code, which asks the user before a command runs, stopped appearing for two kinds of bash command in version 2.1.111. The first kind is a read-only command that contains a glob pattern, a wildcard for matching filenames. The second is a command that starts with `cd <project-dir> &&`. An example of the glob case is:

```bash
ls *.ts
```